A vault, identified by an ID of the form `vlt_*`, supplies secrets to a Claude Managed Agents session. Two kinds are available: MCP credentials, which refresh automatically, and `environment_variable` secrets, which are substituted at egress. A session names its vaults in the optional `vault_ids` array. That array is accepted on the create request only, and an update request that sets it is rejected.

```ts
// TypeScript SDK; vaultId holds a vlt_* ID
const session = await client.beta.sessions.create({
  agent: agent.id,
  environment_id: environmentId,
  vault_ids: [vaultId],
});
```